# Reply to a new teammate about slide decks and Agent Skills

Hi Priya,

You asked why making a PowerPoint deck needed no preparation on claude.ai, yet you couldn't find the same Skill in Claude Code. Nothing is broken. Agent Skills are packaged instructions and resources that Claude uses when they are relevant, and they come in two kinds: pre-built ones from Anthropic and custom ones that we write.

Skills exist across Claude's agent products, including claude.ai, Claude Code, the Claude API and Claude Managed Agents, but the products don't all offer the same set.

On claude.ai you get both kinds. The pre-built Skills are active whenever you create documents, which is why your deck required no setup.

Claude Code is different. Custom Skills work there, but the pre-built document Skills for PowerPoint, Excel, Word and PDF are not available. It does come with the open-source Claude API skill bundled in.

You also wanted to add our brand-voice Skill to claude.ai. Package it as a zip file and upload that. Two conditions apply: the plan must be Pro, Max, Ultra, Team or Enterprise, and code execution must be enabled.

If the deck generator later becomes a backend service, the Claude API supports pre-built and custom Skills alike. Its details also carry over to the cloud platforms that offer Skills, except where sharing scope or a platform's availability differs, so check those two points before we pick one.

Best,
Daniel